Which audience should the signed token carry when a server calls Claude as the company's service account? The engineer behind a crop-advisory chatbot, which charges farm cooperatives for their usage, left the audience field of the federation rule empty and assumed any value would pass.

With Linked billing (Claude Platform OAuth, in beta), the back end sends Claude API requests as its operator service account and authenticates through federation, using a JWT from its identity provider. That JWT must have the federation rule's audience. A blank audience on the rule means the expected value is `https://api.anthropic.com`.

The engineer requests a JWT with that audience, writes it to a file, and puts the file's path in `ANTHROPIC_IDENTITY_TOKEN_FILE`, which is where the Anthropic SDK and CLI look. The client assertion sent to `auth.claude.com` is a separate use of a JWT and follows its own audience rule.